**Paying twice for the same tool descriptions**

Every tool schema passed in the `tools` parameter of a Claude API request is rendered into that request for the model to read. Writing "here are your available tools" in the system prompt and listing them again sends the same names and descriptions a second time, which inflates the prompt prefix. An insurance claims agent in the Claude Cookbook's cost optimization guide (August 9, 2026) became 392 tokens lighter once that duplicate listing was deleted. The duplicate listing is called a tool recap, and a lean system prompt leaves it out.